**Where a join token goes in different Zoom Meeting SDK Linux versions**

Passing a token when a Linux bot joins a Zoom meeting depends on the SDK version, because the available fields differ and their existence has to be verified first. The Meeting SDK Linux guide in the partner-built Zoom plugin for Claude gives three options on the `withoutloginuserJoin` parameters. An OBF token goes into `app_privilege_token` in v5.15+, or into `onBehalfToken` in some versions. As an alternative, a ZAK token goes into `userZAK`.

```cpp
auto& params = join_param.param.withoutloginuserJoin;
// params.app_privilege_token = obf_token;  // v5.15+
// params.onBehalfToken = obf_token;        // Some versions
// params.userZAK = zak_token;              // Alternative
```